**We removed the IAM roles from our old EFS bucket. If someone picks it for a workspace by mistake, the save will just fail validation, won't it?**

You can't count on that. With Enterprise Frontier Safeguards (EFS, in beta), Anthropic skips the pre-save check of a **Draining** bucket (one that a workspace used before but none uses now) in two situations: on Claude Platform on AWS, or when your roles have fixed names. In those cases the save can succeed even though Anthropic is unable to write to your customer-owned Amazon S3 bucket.

After the roles are gone, don't select the bucket for any workspace until they are back. If CloudFormation created them, redeploying doesn't restore access, so contact your Anthropic account team first.